**How does the SDK thread helper even know that a different model answered, and when does it go back to small requests? New to `fallbacks` on the Claude API.**

It looks in `usage.iterations` for a `fallback_message` entry. Server-side fallback works with message threads (beta) on the Claude API, but a thread keeps one model, so the API doesn't store a turn written by a fallback model. When the helper finds the entry, it keeps the response and, without waiting for a 404, makes the next turn a create request with the full conversation and the `model` and `fallbacks` you set. It does this on every turn for as long as a fallback model keeps answering. After the model you requested answers, the helper returns to continue requests that carry only new messages.